Three disconnected widgets sit on a pest control company's website: a searchable FAQ, a generic chat box that discusses anything, and a form for price estimates. The developer maintaining them wants one conversation that does all three jobs properly.

Anthropic's customer support agent guide for Claude Platform matches that goal. It builds a customer support chatbot with Claude that answers product questions, stays on topic, and generates quotes through tool use. Tool use here means that Claude sends a request to call a quote generation API with details collected from the customer, then presents the result in the chat.

The guide's worked example is car insurance, in Python. The developer follows the same pattern with pest control content: treatment questions get answers, unrelated questions get redirected, and estimate requests go to the company's pricing API.